Backing up Claude's memory, or carrying it to a different AI service, can be done without opening Settings. The user asks for the memory directly in a conversation with Claude and saves the response by copying and pasting it into a file on their own computer. The wording Anthropic suggests for this request is: "Write out your memories of me verbatim, exactly as they appear in your memory."